Reddit MCP Buddy, a plugin for browsing Reddit in Claude Desktop, is described in its Claude marketplace listing as "Rate Limit Optimized." The listing puts the figure at "Up to 100 requests/minute with authentication." That number carries a condition: it is stated for authenticated use, and the listing does not attach it to the plugin's anonymous mode.